**Q: Python MCP SDK 2.4.0: which class do I instantiate for a server, and where do the imports live?**

In the Python SDK for the Model Context Protocol (MCP), version 2.4.0 or higher, the class is `MCPServer`, imported from `mcp.server`. The weather server tutorial starts its file with these SDK imports and this instance:

```python
from mcp.server import MCPServer
from mcp.server.mcpserver.exceptions import ToolError
from mcp.types import CallToolResult, TextContent, ToolAnnotations

mcp = MCPServer("weather", version="1.0.0", subscriptions=False)
```

`ToolError` comes from `mcp.server.mcpserver.exceptions`, while `CallToolResult`, `TextContent` and `ToolAnnotations` all come from `mcp.types`. The call passes the name `"weather"` and the version `"1.0.0"`. The `subscriptions=False` argument keeps the server from claiming to send list-change notifications, which this weather server never sends.